# Code review: a Claude Code Security filter for compliance activities

The change under review queries the Compliance API for Claude Code Security events (wrapped for reading):

```
GET /v1/compliance/activities
  ?activity_types[]=claude_code_security_scan_created
  &activity_types[]=claude_code_security_scan_project_member_updated
  &activity_types[]=claude_code_security_vulnerability_deleted
  &activity_types[]=claude_code_security_webhook_updated
```

**Scans.** The filter sees scans start and nothing more. Add `claude_code_security_scan_cancelled` for in-flight scans cancelled on a project, and `claude_code_security_scan_run_updated` for a single run that was archived, unarchived or resumed after a billing pause. Security Center scanning being enabled or disabled for the org is `claude_code_security_center_config_updated`.

**Project access.** `claude_code_security_scan_project_member_updated` concerns one person's access being granted, changed or revoked. Sharing a scan project with the organization, or making it private, is the separate type `claude_code_security_scan_project_visibility_updated`.

**Findings.** `claude_code_security_vulnerability_deleted` means permanent deletion only. Dismissals are recorded as `claude_code_security_vulnerability_updated`, along with findings that are restored, marked fixed or reopened. To see when a Claude Code remediation session is created for a finding, include `claude_code_security_vulnerability_fix_session_created`.

**Webhooks.** Rotation of an outbound webhook's HMAC signing secret has its own type, `claude_code_security_webhook_secret_updated`. The filter also lacks `claude_code_security_webhook_created` and `claude_code_security_webhook_deleted`.

Please append these values:

```
  &activity_types[]=claude_code_security_center_config_updated
  &activity_types[]=claude_code_security_scan_cancelled
  &activity_types[]=claude_code_security_scan_run_updated
  &activity_types[]=claude_code_security_scan_project_visibility_updated
  &activity_types[]=claude_code_security_vulnerability_updated
  &activity_types[]=claude_code_security_vulnerability_fix_session_created
  &activity_types[]=claude_code_security_webhook_created
  &activity_types[]=claude_code_security_webhook_deleted
  &activity_types[]=claude_code_security_webhook_secret_updated
```

Do not shorten the list by adding `exclude_activity_types[]` to the same request, since the two parameters cannot be combined.